A Managed Agents (beta) agent that needs fast mode on Claude Models on Google Cloud (Anthropic managed) should use Claude Opus 5.5, since Claude Opus 5 has the mode only on the Claude API. On the Claude API itself, either of the two models qualifies. The mode is requested by setting `speed` to `"fast"` in the agent's `model` object.

```python
model={"id": "claude-opus-5-5", "speed": "fast"}
```